Before adding a new language model to her company's product, a program manager has to write down how everyone will know the project worked. She is looking for an example of criteria that another team actually used.

Rogo, the finance AI platform, offers one. In a Q&A with Anthropic, Head of Product Strib Walker said success with Claude had three components for Rogo. The first was measurable improvement on Rogo's internal finance benchmarks. The second was production-grade quality on artifact generation, the creation of outputs such as PowerPoint decks and Excel models, as graded by Rogo's finance evaluators. The third was a deployment that met the security, privacy, and compliance bar Rogo's customers require, at the speed those customers expect Rogo to move. The list therefore covers benchmark results, expert-graded output quality, and the conditions of the deployment itself.